A FinOps specialist preparing a cost review wants a table of Claude spend by where requests were processed. She filtered for two regions and wonders how to catch the rows that list no region at all.

In the Claude API's legacy Get Cost Over Time endpoint (Claude Enterprise plan, API key with the `read:analytics` scope), the `inference_geos[]` filter selects inference regions and accepts three values: `global`, `us` and `not_available`. The last one matches rows whose region is unset:

```
GET /v1/organizations/analytics/cost_report?starting_at=2026-03-01T00:00:00Z&inference_geos[]=not_available
```

For her table, grouping is simpler than running one filtered request per value, because `group_by[]=inference_geo` breaks each time bucket into per-region rows. Since this report is legacy, new integrations should go to `GET /v1/organizations/analytics/cost` in the Usage and Cost Analytics API.